Putting a service account into a Claude Platform workspace is open to two kinds of people: organization admins, and organization developers who hold Workspace Admin in the target workspace. They choose **Add to workspace**, found in the account's menu and on the account's own page. Both this action and the workspace filter for viewing one workspace's accounts start from the Claude Console's Service accounts page at `platform.claude.com/keys/service-accounts`.